The JWKS mode of a Workload Identity Federation issuer decides how to repair signing-key failures on Claude Platform. JWKS stands for JSON Web Key Set, the issuer's keys used to verify a JWT. A failed fetch, a stale set, or a JWT signed with a key absent from the set each causes `401 authentication_error`. In `inline` mode, update the issuer with the rotated keys. In `discovery` or `explicit_url` mode, confirm that the JWKS endpoint is reachable on port 443.